**Which features are off or changed under CMEK**

Not every feature stays the same when an organization uses customer-managed encryption keys (CMEK), meaning its own encryption keys: some are off, and others are changed. The Claude changelog noted this when it announced that Unified Claude works with CMEK for eligible organizations that have set it up. To find out which features are affected, the changelog directs readers to the list on the page titled "What CMEK covers on Claude Enterprise."